**Where a delegated member finds analytics in Claude Enterprise**

Someone who was told they can see analytics for a Claude Enterprise organization might search organization settings and come up empty. For a member whose access comes from a custom role, the place to look is Settings > Analytics. Custom roles are defined by the organization and take effect for members set to "Custom," and the permission involved here is Analytics access.